The Zoom plugin for Claude, in the anthropics/knowledge-work-plugins repository, includes a Meeting SDK Android reference on versioning and compatibility that recommends three practices. The first is to pin the exact SDK artifact version in Gradle. The second is to track enum and interface additions from one release to the next. The third is to validate custom UI flows after every update of the Zoom Meeting SDK for Android.